Finding fixture cases, parsing the captured streaming responses, and asserting that an expected message is a deep subset of the accumulated one are the jobs planned for an upcoming assertion-helper package in anthropics/anthropic-sdk-php. The primary tests will use those assertions. Because the package's API is still under design, the repository holds only a stub for now, in the placeholder `util/` directory of its fixtures.